# Progress updates: where the narration between tool calls goes on Claude Fable 5.2

An agent that runs several tools in a row often writes a short line before a call, such as "Running the test suite next." The block type that carries this narration differs by model. Claude Opus 5 emits it in `text` blocks. Claude Fable 5.2 emits it as a progress update, a kind of `thinking` block, and places no more than one before any tool call.

Whether a Messages API client sees that narration as text depends on `thinking.display`:

| Value | Progress updates | Reasoning | Status |
|---|---|---|---|
| `"updates"` | Returned as text | Hidden | Beta |
| `"summarized"` | Returned | Returned | |

A chat product that wants a status line and nothing more fits `"updates"`. A debugging console where developers also want to follow the reasoning fits `"summarized"`. With either value, the display code renders the `thinking` blocks between `tool_use` blocks and skips the empty ones.

Turning thinking off is no way to get the old `text` narration back. Adaptive thinking, where the model sets when and how much it reasons, is permanent on Claude Fable 5.2. Sending `thinking: {type: "disabled"}` fails with a 400 error at all effort levels, although Claude Opus 5 permits it up to `high`. Lower effort reduces token spend, and `max_tokens` must be large enough for thinking and response text together.

Model switches affect `thinking` blocks in one direction. Claude Fable 5.2 reads blocks from Claude Opus 5. When a conversation moves from Claude Fable 5.2 to Claude Opus 5, the API removes the Claude Fable 5.2 blocks without billing them, and the request succeeds.